**Q: My understanding is that Rocket Money's Rowan is mostly a smarter way to pull up spending charts and dashboards. Have I got that right?**

No, the stated goal runs the other way. Chase Adams, Rocket Money's VP of AI Engineering, told Anthropic: "I don't want to make anyone open a dashboard or read a graph." Rowan is Rocket Money's financial assistant, built on Claude and reached by text message, and Adams wants it to notice things on its own and simply tell the user. His examples were a subscription the user forgot about and a charge that looks off. The experience he said the team is going for is one where people get the value without having to think about it.